# Troubleshooting the Contract Reasoning Skill

The problems below can arise with Contract Reasoning, the skill in Anthropic's experimental Claude for Healthcare plugin that answers questions across contracts through a local documents server.

**The server complains about Node.js at startup.** It requires Node.js ≥ 22.13 on the PATH and announces when the runtime is missing or outdated. Install or upgrade Node.js. Apart from that, the server needs no install step unless scans or Office files are involved.

**A scanned contract never appears in any answer.** The likely cause is that liteparse (`@llamaindex/liteparse`) is not installed. It is the only extractor in the skill that can perform OCR. In the README's measurement, `pdftotext -layout` produced 0 characters on a scanned page, so without liteparse such a contract is filed as unreadable and is left out of every answer. DOCX, XLSX and PPTX files depend on liteparse as well, whereas PDFs with a text layer do not. The fix is:

```bash
cd <plugin>/servers/documents && npm install
```

**Scans fail on a host with no network, and no reason is given.** OCR has to download the tesseract language file `eng.traineddata` (~15 MB) on its first run, caching it afterwards (on macOS, under `~/Library/Application Support/tesseract-rs/tessdata/`). On an airgapped machine, place the file there or elsewhere ahead of time and set `TESSDATA_PREFIX`. Extraction of text layers with `lit parse --no-ocr` works offline.

**After a plugin upgrade, the server reports a schema change.** No migration exists. The startup message names the file to remove, which is `~/.claude/data/healthcare/documents/data.sqlite`. The `parsed/` cache can be left in place, and the next `/contracts` command re-ingests the corpus automatically.